# Troubleshooting: missing methods and unexpected verbs in the Anthropic Rust SDK organization calls

**An `update` call shows up in request logs as `POST`.** That is the expected verb. In the Anthropic Rust SDK, `update` for federation rules, service accounts, organization users, workspaces, workspace rate limits and workspace members sends `POST` to the resource's ID path, and awaiting it returns the resource's own type.

**Two service account `POST` requests are hard to tell apart.** Read the path. On `client.organization().service_accounts()`, `POST /v1/organizations/service_accounts` is `create(ServiceAccountCreateParams)`, `POST /v1/organizations/service_accounts/{service_account_id}` is `update(ServiceAccountUpdateParams)`, and `POST /v1/organizations/service_accounts/{service_account_id}/archive` is `archive(ServiceAccountArchiveParams)`. All return `ServiceAccount`, as does `retrieve(ServiceAccountRetrieveParams)`, the `GET` on the ID path. A `GET` on the bare collection is `list(ServiceAccountListParams)`, returning `Page<ServiceAccount>`.

**`client.organization().users()` has no `create`.** The accessor offers four methods, and creation is not one of them. `list(UserListParams)` sends `GET /v1/organizations/users` and returns `Page<OrganizationUser>`. The other three use `/v1/organizations/users/{user_id}`: `retrieve(UserRetrieveParams)` with `GET` and `update(UserUpdateParams)` with `POST` return `OrganizationUser`, and `remove(UserRemoveParams)` with `DELETE` returns `UserRemoveResponse`.

**A workspace rate limit cannot be fetched with `retrieve`.** `client.organization().workspaces().rate_limits()` has just two methods. Read the limits with `list(RateLimitListParams)`, which sends `GET /v1/organizations/workspaces/{workspace_id}/rate_limits` and returns `Page<WorkspaceRateLimit>`. Change one with `update(RateLimitUpdateParams)`, which sends `POST /v1/organizations/workspaces/{workspace_id}/rate_limits/{rate_limit_id}` and returns `WorkspaceRateLimit`. The update path needs both the workspace ID and the rate limit ID.